**Can I leave our old Claude API key in place as a fallback while I add the gateway's token? Seems harmless.**

No, leaving it changes what the gateway receives. When a self-hosted Claude Managed Agents server uses a gateway under the default `anthropic` provider and has both `ANTHROPIC_AUTH_TOKEN` and `ANTHROPIC_API_KEY`, it sends the API key to the gateway in place of the token. Delete `ANTHROPIC_API_KEY` in the same change that adds `ANTHROPIC_AUTH_TOKEN`.

Where the key lives depends on the install. On Docker Compose it is in `.env`. On Kubernetes it is in the `cma-server-upstream` Secret, unless your server values file has `earlierNames: true`, in which case that Secret has a different name.